Client-side MCP helpers are missing from one place a developer might look for them: the Anthropic Rust SDK. In languages such as Python and Go, these functions convert between Model Context Protocol (MCP) types and Claude API types for code that manages its own MCP connection. Rust has no such functions. A Rust program can still use a remote MCP server's tools by setting the `mcp_servers` API parameter, part of the Messages API's beta MCP connector, along with a matching `mcp_toolset` in `tools`.